Twenty-four hours and 5 minutes are the two expiry windows to plan around when continuing stopped turns on the Claude API with the Resumable Messages beta. The 24-hour clock starts at the response that delivered the token, so a turn paused in the afternoon can still be picked up the next morning. That longer window applies to an ordinary resumption token, and the 5-minute window applies to an `available_on_other_model` token.